# Decision Guide: Which Invezgo Data Fits Your Question?

Invezgo is a Claude connector for Indonesia Stock Exchange (IDX) data and for your own Invezgo account. Its marketplace listing groups the data by theme, so the subject of your question points to the group to ask about.

**If you want to know what brokers are doing,** ask about broker data. It covers the broker summary, known as *bandarmologi*, plus broker accumulation and distribution, broker inventory and broker stalker. Money flows are available as Sankey diagrams.

**If you want to know who holds a stock,** ask about shareholder composition. Invezgo reports owners whose stakes exceed 1% and those whose stakes exceed 5%. It also has KSEI ownership by investor type, insider transactions and relationships among shareholders.

**If your question is about a price or an index,** look to the chart and intraday data. The listed tools include `chart`, `chart-indicator` and `index-chart`, along with `intraday`, `intraday-data` and `intraday-index`. Batch tools appear too: `batch-intraday-data`, `batch-intraday-index` and `batch-order-book`.

**If the question concerns your own positions,** ask about your account. The connector can read your portfolio, unrealized gain/loss, watchlists, trading journal and trade summary, which lets Claude analyze what you actually hold.

**If you want to place a trade,** this connector is the wrong tool. Its tools are all read-only, and the listing states that it never places orders, moves funds or changes your account.